**Deprecated `decision` and `reason` fields in Claude Code `PreToolUse` hooks**

The top-level `decision` and `reason` fields are deprecated for `PreToolUse` hooks in Claude Code. Their replacements go inside the `hookSpecificOutput` object. `decision: "approve"` becomes `permissionDecision: "allow"`, `decision: "block"` becomes `permissionDecision: "deny"`, and `reason` becomes `permissionDecisionReason`. A hook that used to return a top-level block with a reason now returns this:

```json
{
  "hookSpecificOutput": {
    "hookEventName": "PreToolUse",
    "permissionDecision": "deny",
    "permissionDecisionReason": "My reason here"
  }
}
```